**Reading decision and reason_code on Claude Code's safety_event**

*Q: What's `"sent_back"`? And how does a managed deny rule look?*

On `claude_code.safety_event`, sent by Claude Code v2.1.307 through v2.1.311 but not by v2.1.312 or later, `decision` is `"accept"`, `"reject"` or `"sent_back"`. The last value means a hook blocked a result or the end of a turn. `reason_code` holds the check's reason, for example `"rule:policySettings"`, `"mode:dontAsk"`, `"hook:PreToolUse"` or `"classifier:auto-mode"`.

When a deny rule in managed settings refuses a Bash command, the event's own attributes include:

```json
{
  "event.name": "safety_event",
  "category": "managed_policy",
  "decision": "reject",
  "decision_source": "config",
  "reason_code": "rule:policySettings",
  "rule_source": "policySettings",
  "tool_name": "Bash"
}
```